**A `503` when serving a plugin version**

In a Claude Enterprise organization with content scanning on, a Plugins API request to change the served version can return `503`, meaning a fresh check found the scan result still unavailable. That re-check can instead end in `400 scan_failed` if the scan was unable to run; in general, whatever it finds decides the response. For such a version, API output leaves open whether members are being denied the plugin. The state that triggers this is a `content_scan` with `status` `errored` and `reason` `scan_unavailable`.